Anthropic's August 20, 2026 post on Claude Academy makes a case for learning about AI now. It argues that as model intelligence continues to evolve, the need for everyone to understand how to use AI safely and effectively becomes more urgent. In Anthropic's view, AI education helps people accomplish more and make informed decisions about how they want AI to show up in their communities and workplaces. It also helps individuals and organizations take advantage of potential benefits, such as reducing manual work, unlocking new ways of working, and upskilling in new areas, while mitigating some of the risk.